Omar, a bootcamp graduate, called his Model Context Protocol (MCP) server simply `weather` because it looked tidy. He logged in with his GitHub account through `mcp-publisher login github`, ran `mcp-publisher publish`, and was told "You do not have permission to publish this server".

The MCP Registry (currently in preview) ties the server name to the authentication method. With GitHub authentication, the name must start with `io.github.your-username/`, using the publisher's own username. For the account `my-username`, the `name` property in `server.json` looks like this:

```json
{ "name": "io.github.my-username/weather" }
```

Omar changes `name` to carry his own prefix. His server is an npm package, so the `mcpName` property in `package.json` has to hold the same value, because the two must match. A name without that prefix keeps failing under GitHub authentication with the same permission error.